Tool use with the Claude API involves a loop in which Claude asks for a tool and the tool is executed. C# developers who want that loop to run automatically can use a helper from Anthropic's official C# SDK. The helper is in beta, and it is found among the beta helper utilities imported as shown here:

```csharp
using Anthropic.Helpers.Beta;
```

Its name is `BetaToolRunner`.